**Shell commands that run in the wrong folder**

Anika works in a monorepo with many packages. After Claude Code changes into a subfolder to run tests, a later shell command fails because it expected the project root. She keeps reminding Claude in her prompts to go back to the top first.

An environment variable addresses this. Claude Code 1.0.18, released on June 9, 2025, added `CLAUDE_BASH_MAINTAIN_PROJECT_WORKING_DIR`, which freezes the working directory for bash commands. Anika sets it in the environment from which she starts Claude Code, and she can drop the reminders.

Version 1.0.18 also added streaming input support without requiring the `-p` flag, the short form of `--print`. A colleague who had passed `-p` only to stream input into Claude Code no longer needed the flag for that purpose.